**Video transcode takes ten minutes and it's invoked via programmatic tool calling. I planned to hold my reply until it finishes. Okay?**

That's too long. With programmatic tool calling in the Claude Messages API, the code that Claude wrote waits about 4 minutes for the result. A running result isn't an option either, because a call that code makes can't be async.

Send one final result inside that window and say in it that the work continues, for example: "Transcode started and still in progress." Claude can get the output from a later tool call, such as a call to a tool of yours that reports the transcode's status.

Holding the reply is right only for work that ends within the roughly 4 minutes. Then you send one final result when the work is done.